# The `WIN32` Symbol and the Shape of Zoom SDK Interfaces

An interface in the Zoom Windows Meeting SDK is a C++ class whose methods an application must implement, and the set of those methods depends on a preprocessor symbol. The SDK headers place platform-specific methods inside `#if defined(WIN32)` blocks. For that reason the build-errors guide of the Zoom plugin for Claude, in Anthropic's knowledge-work-plugins repository, lists `WIN32` as a required definition. Leaving it out, the guide says, causes an app to miss required methods or to declare methods that are not in the interface.

The guide's method counts for SDK v6.7.2.26830 show the effect. `IMeetingServiceEvent` has 9 required methods, of which 8 are general and 1 is WIN32-specific. `IAuthServiceEvent` has 6, made up of 5 plus 1 WIN32-specific method. `IZoomSDKRendererDelegate` has 3.

Defining the symbol is a project setting. A Visual Studio `.vcxproj` file carries it in its preprocessor list:

```xml
<PreprocessorDefinitions>WIN32;_DEBUG;_CONSOLE;%(PreprocessorDefinitions)</PreprocessorDefinitions>
```

CMake projects add it to the target:

```cmake
target_compile_definitions(YourTarget PRIVATE WIN32)
```

Application code should also guard its overrides the way the SDK guards the originals. A bare `void onNotificationServiceStatus(...) override;` fails when `WIN32` is undefined, and the guide's remedy for the resulting error C3668 is to match the SDK's condition:

```cpp
#if defined(WIN32)
void onNotificationServiceStatus(...) override;
#endif
```